About 30% is the improvement Anthropic reported in Claude's judgment of when to respond in a Slack channel and when to stay quiet. The company gave this approximate number on August 13, 2026, when it announced a beta update that has Claude read the whole channel before deciding to jump in. That update applies to Claude Tag, on Team and Enterprise accounts.